**Postmortem exercise: half-finished replies in a mobile assistant**

This fictional review concerns an app built on Claude Managed Agents (beta) that rendered event deltas, the `event_delta` previews of text that the model is still writing.

**Symptom.** Some users saw replies that ended mid-sentence and never filled in.

**First cause: shed deltas.** The app displayed its accumulated preview and discarded the later `agent.message`, the buffered event sent once a model request completes. Previews are best effort. Under load the server can stop sending deltas for an event, leaving the client with a contiguous prefix and nothing after it. The buffered message had arrived whole in these cases, and the app ignored it.

**Second cause: lost connectivity.** When a phone changed networks, the app reopened the stream and waited for typing to continue. Deltas go only to the connection that opted in, for as long as it stays open, so nothing was replayed. The session-level stream and session thread streams behave alike here. The replacement connection had also opened after the model request started, which meant no deltas for that in-flight reply and no way to request them.

**Fixes.**

1. Show preview text as provisional, and overwrite it with the `agent.message` content. A preview is never stored as the answer.
2. After a drop, reopen the stream and list the event history with `GET /v1/sessions/{session_id}/events`. The history contains the buffered events emitted during the gap, including the `agent.message` that the preview was waiting for. It contains no deltas.
3. Open the opted-in stream before sending the `user.message`, so that the connection exists when the model request starts.